The `/v1/oauth/par` response in Sign in with Claude (beta) has status HTTP 201 when `auth.claude.com` accepts a pushed authorization request, the back-end call that keeps sign-in values out of the browser. Its JSON body has two fields:

```json
{
  "request_uri": "urn:ietf:params:oauth:request_uri:EXAMPLE",
  "expires_in": 600
}
```

`request_uri` is a URN that the browser carries, with your client ID, in place of the pushed values. `expires_in` gives its lifetime, 600 seconds.